Priya maintains an inventory lookup tool that she hands to Claude, and her only way of judging it is to type a few questions by hand and see whether the answers look right. She wants a check she can repeat after every change.

The "Tool evaluation" notebook in the Claude Cookbook, published September 10, 2025, is built for this. It is written in Python with the Anthropic SDK and sets the model to `claude-sonnet-4-6`. Priya writes her questions and expected answers as tasks in an evaluation file. An agent then runs each task independently, using the list of tool definitions she supplies. A tool definition is the description of a tool that Claude receives through the `tools` parameter.

```python
from anthropic import Anthropic

client = Anthropic()
model = "claude-sonnet-4-6"
```

Priya starts a run by passing the path of her file and her tool list to `run_evaluation(eval_path, tools)`.